**First time building on Claude Platform OAuth. When a customer disconnects our app from their side, will Anthropic at least email our developer account so we can update our records?**

No. With Linked billing, which is in beta, customers unlink your app on Anthropic's Linked platforms page, and Anthropic doesn't pass that on to you. You receive no email and no webhook event. The unlink email goes to the customer's own Admin and Billing members.

Keeping your records current is up to your app: decide how often it checks whether each customer is still linked. Without a check, your first sign may be billed requests refused with `user_profile_billing_not_authorized`.